A board-game publisher drafts flavor text with Claude Fable 5.2 and checks rulebooks with Claude Opus 5.6. The engineer plans to paste one set of three backup models into both services, for use when a request is declined.

The two sets differ by one model. Entries in a `fallbacks` list on the Claude API, and retries that redeem fallback credit, must use a permitted fallback model of the model that was requested:

| Requested model | Permitted fallback models |
| --- | --- |
| Claude Fable 5.2 | `claude-fable-5-1`, `claude-opus-5`, `claude-opus-4-8` |
| Claude Opus 5.6 | `claude-opus-5-5`, `claude-opus-5`, `claude-opus-4-8` |

A shared list is limited to `claude-opus-5` and `claude-opus-4-8`. To use a third option, the flavor-text service adds `claude-fable-5-1` and the rulebook service adds `claude-opus-5-5`. Any model that the publisher can't access counts as not permitted.